The AWS Lambda skill is the core skill of the AWS Serverless plugin in the Claude plugin marketplace. It covers the full lifecycle of serverless development. That starts with initializing projects and configuring event sources (DynamoDB, SQS, Kinesis and Kafka), and extends to performance tuning, cold-start mitigation, and observability with CloudWatch and X-Ray.